**The December 17, 2024 Privacy Policy update: processor examples and interaction methods**

Anthropic's Privacy Policy update effective December 17, 2024 revised wording in two areas, among other changes. It gave more relevant examples of the instances in which Anthropic acts as a data processor when processing personal data on behalf of its commercial users. It also better reflected the variety of interaction methods available with Claude, such as dictation.